# Walkthrough: A Migration Agent Resumes After a Context Reset

An agent on `claude-opus-5-6` is moving database tables to a new schema, with the Claude API memory tool (`memory_20250818`) storing notes under `/memories`. Its prompt restricts what is saved: "Only write down information relevant to the schema migration in your memory system." The calls below are illustrative, and the replies use the recommended strings that the application's handler returns.

**Saving progress.** The memory protocol that the API injects tells Claude to record status, progress and thoughts as it works. Its "ASSUME INTERRUPTION" clause warns that the context window might be reset at any moment, putting unsaved progress at risk.

```json
{"command": "create", "path": "/memories/migration.txt",
 "file_text": "users: pending\norders: pending\n"}
```

Reply: `File created successfully at: /memories/migration.txt`

**After the reset.** Step 1 of the protocol is a `view` to find earlier progress, which surfaces the file. An ambiguous edit follows:

```json
{"command": "str_replace", "path": "/memories/migration.txt",
 "old_str": "pending", "new_str": "done"}
```

Two lines match, so the handler edits nothing and returns ``No replacement was performed. Multiple occurrences of old_str `pending` in lines: 1, 2. Please ensure it is unique``. A misspelled `old_str` would have produced ``"No replacement was performed, old_str `{old_str}` did not appear verbatim in {path}."`` instead. Retrying with `users: pending` yields `The memory file has been edited.` and a numbered snippet.

**Remaining write commands.**

| Command | Fields besides `command` | Success reply |
|---|---|---|
| `insert` | `path`, `insert_line`, `insert_text` | `The file {path} has been edited.` |
| `rename` | `old_path`, `new_path` | `Successfully renamed {old_path} to {new_path}` |
| `delete` | `path` | `Successfully deleted {path}` |